A maintainer of a large library wrote extensive guidance for automated reviews of her team's code. Some reviews appeared to skip parts of it, and she wanted to know whether all of her text had been included.

Her guidance lived in REVIEW.md, a file of instructions for Code Review, and those instructions can be cut or left out of a review when they exceed a size limit. Claude Code 2.1.280 improved the Code Review check run to report this. The check run says when REVIEW.md instructions were cut or left out for exceeding a size limit, and it names both the file and the limit. The maintainer can open the check run for a review, read which file was affected, and compare that file against the stated limit.